**Q: Once the model is built from the drawing, what else lands in front of the estimator?**

The path C2 build in Claude for Manufacturing's `rfq-to-quote` skill ends with three things.

First come proposed setups and operations, by machine class from the Plant context: which faces each setup reaches, the fixture note, which features each operation cuts, and outside processes as their own operations. Each assumption sits on the operation it belongs to.

Second are questions for the estimator: every inferred datum (one assigned from the dimension scheme), every assumption that changes the operation list, and every tolerance tighter than the plant has demonstrated on that process.

Third, cost-down ideas go in `cost_down_proposals`, which is internal and never goes to the customer.